Anthropic's Messages API tests of mid-conversation changes ran on Claude Fable 5.1, Claude Opus 5.5, and Claude Sonnet 5.5, using a cached conversation of about 100,000 tokens containing the model's first reply with its thinking. A system prompt edit reached $1.26 USD, about 25 to 50 times the cost of sending that text as a mid-conversation system message. A top-level effort change reached $1.02 USD, 20 to 40 times the cost of per-message effort (beta). Sent in a message, either change cost at most $0.026 USD.